`ant beta:organization:spend-limits` is the `ant` CLI command group for Claude Enterprise's Spend Limits API. Each Anthropic SDK exposes the same endpoints under its beta namespace, spelled in that language's style:

| Language | Accessor |
| --- | --- |
| Python | `client.beta.organization.spend_limits` |
| TypeScript | `client.beta.organization.spendLimits` |
| C#, Go | `client.Beta.Organization.SpendLimits` |
| Java | `client.beta().organization().spendLimits()` |
| PHP | `$client->beta->organization->spendLimits` |
| Rust | `client.beta().organization().spend_limits()` |